**The memory checkbox for claude.ai data exports**

The import wizard in Claude Desktop on third-party (3P), version 20.10192.0 or later, has a checkbox for the memory that Claude has of the user on claude.ai. It lets a claude.ai data export bring that memory onto the device. The checkbox starts out selected if the user signed in to claude.ai to get the export. Claude uses the imported memory right away, including when scheduled tasks run. An administrator who wants to keep that memory out turns off memory for everyone.